An API key outranks a Linked billing customer's OAuth access token (Claude Platform OAuth, beta) when both arrive on one Claude API request. The API authenticates the request with the key. The token's purpose is to bill only its own customer, and that limit no longer applies once the key has been used. Some clients can send both credentials when `ANTHROPIC_API_KEY` is set beside the token. The Models endpoints depart from the rule: a request to them that carries both credentials can be refused.